For two months, nobody at a museum audio-guide company could pull records of Anthropic staff viewing the company's Claude API content. The developer picking up the work finds that the Compliance API was off the whole time and expects a permanent hole in the history.

The company had Access Transparency enabled throughout, so the records exist. Access Transparency writes an `anthropic_access` activity for each human view of covered content by Anthropic personnel, and Anthropic records these events even while the Compliance API is off. Reading is what depends on the setting: an organization can retrieve the events only while the Compliance API is on.

Switching it off therefore cut access and left recording untouched. Once the Compliance API is turned back on, its Activity Feed returns the events, including any from those two months.